**Question.** Need a scoring rubric for approving Agent Skills. How many risk categories, and how are they weighted?

**Answer.** Seven. The enterprise risk tier assessment for Agent Skills gives each indicator a concern level, and you evaluate every Skill against all of them before approving deployment.

High concern applies to five:

1. Code execution (bundled scripts)
2. Instruction manipulation
3. MCP server references (`ServerName:tool_name`)
4. Network access patterns
5. Hardcoded credentials

Medium concern applies to two:

6. Filesystem access scope
7. Tool calls

The Medium items still need review. Filesystem scope means paths outside the Skill directory, broad glob patterns, or `../`, which might reach unintended data. Tool calls means instructions directing Claude to use bash, file operations, or other tools, and you review which operations are performed.